**Where the `anthropic` package name comes from in Go**

Go code that calls the Claude API often contains identifiers prefixed with `anthropic.`, even though no import line ends in that word:

```go
package main

import (
	"github.com/anthropics/anthropic-sdk-go/v2"
)

func main() {
	client := anthropic.NewClient()
	_ = client
}
```

The prefix is the package name, and it differs from the last segment of the path, which is `v2`. To get that package, a file imports the Anthropic SDK for Go by its full path, suffix included: `github.com/anthropics/anthropic-sdk-go/v2`.